**Worked example: which Claude API version do these two .NET services send?**

Two services at one company call the Claude API with the Anthropic C# SDK. Both installed it from NuGet, where it is published as `Anthropic` (https://www.nuget.org/packages/Anthropic):

```bash
dotnet add package Anthropic
```

The billing service references version 13.0.0 of the package. The search service was set up earlier and references a major version below 13. An engineer wants to know which of them uses API version `2026-10-21`.

*Step 1: state the rule.* An API version applies to every request made to the Claude API. In the C# SDK, the major version of the package, meaning the first number in 13.0.0, decides which one: requests use the API version that was current when that major version was released.

*Step 2: apply it to billing.* Version 13.0.0 was the first release of the SDK to use `2026-10-21`, so billing's requests use that API version.

*Step 3: apply it to search.* Its major version came before 13.0.0, so it does not use `2026-10-21`. Its requests use whichever API version was current when its own major version came out.

*Step 4: work out the change.* A newer minor release within the search service's current major version would leave the API version where it is. Moving to a new API version means upgrading to a new major version of the package, and for `2026-10-21` that means moving to 13.0.0.

The SDK's code lives on GitHub in `anthropics/anthropic-sdk-csharp` (https://github.com/anthropics/anthropic-sdk-csharp).